`"ttl": "1h"` is the setting that gives a Claude prompt cache entry a one-hour lifetime. Prompt caching lets the Messages API resume from a stored prompt prefix, and an entry lasts 5 minutes unless you ask for more. The key goes inside the `cache_control` object, next to `type`:

```json
"cache_control": {
  "type": "ephemeral",
  "ttl": "1h"
}
```

Anthropic charges extra for the longer duration. Any platform that supports prompt caching also supports the 1-hour option.